Lena is reviewing a colleague's React code for a recruiting platform's interview room. The component subscribes to video events when it appears, and she sees nothing that unsubscribes when the candidate navigates to another page.

Her instinct matches the guidance in the partner-built Zoom plugin's reference for the Zoom Video SDK for Web: listeners should always be removed when a component unmounts. The React pattern registers the handler with `client.on` inside `useEffect`, lists `[client]` as the dependency, and returns a cleanup function that calls `client.off` with the same event name and the same handler.

```javascript
useEffect(() => {
  const handler = (payload) => { /* ... */ };
  client.on('peer-video-state-change', handler);

  return () => {
    client.off('peer-video-state-change', handler);
  };
}, [client]);
```

Keeping the handler in a named constant lets both calls refer to it.